**Recognizing that a Claude API thread can't be continued**

When a follow-up call on a server-side conversation fails, a client needs to tell a lost thread apart from other request errors. For Claude API message threads (beta, `message-threads-2026-08-12`), the answer is in the error response: inside `error`, the `details` object holds an `error_code`. If its value is `thread_not_found`, `thread_already_continued`, or `thread_continue_in_flight`, continuing that thread is not possible. A Python client can keep the three values together for the comparison:

```python
LOST = ("thread_not_found", "thread_already_continued", "thread_continue_in_flight")
```